**Q: Who gave the Code with Claude talk about domain experts building things, and what was it on?**

That was Jason Tangen of the University of Queensland. His session was titled "What happens when domain experts can finally build", and it was listed on the Builder stage, one of the tracks in the Code with Claude agenda alongside the Founder stage and the workshops. The schedule placed it in the 10:00 – 10:30 slot. Its stated subject was what happens when deep domain knowledge meets AI-native tooling. Domain experts, in this sense, are people who know a field thoroughly from long work in it, and the session description's example was a cognitive science professor who used Claude Code to ship production tools.